**Q: How many pharma and healthcare companies actually plan to use AI agents soon, and are they ready for it?**

Most plan to, and far fewer feel ready. Deloitte's 2026 State of AI in the Life Sciences and Healthcare Industry report found that 72 percent of healthcare and life sciences companies planned to deploy agentic AI in the next two years, while only 34 percent felt highly prepared to adopt it. Anthropic cites both Deloitte figures in the opening chapter of its Enterprise AI Transformation Guide for Life Sciences, where it reads the 72 percent as evidence of appetite and calls the gap between appetite and readiness "no surprise."